**Effect of the silence reminder on Claude Sonnet 5.5**

The silence reminder is a one-turn note that a developer's harness appends after tool results when Claude Sonnet 5.5 has gone several tool-calling steps without updating the user. It reads, for example, "The user hasn't heard from you in a while: say in a few words what you're doing, then continue." At `high` effort, and when the model has a tool for messaging the user, the reminder leads to more frequent updates and cuts the longest silences. Task quality shows no measurable change.